**Who gives the advice**

The human advisor keeps both the advice and the decision. What Claude contributes comes earlier: gathering information and preparing a draft analysis, which then goes to the advisor for review. Giving investment advice is outside Claude's role. Anthropic sets out this division of work on its page for Claude for Financial Advisors, the plugin that tailors Claude to advisory practices.